**`docker compose stop tunnel-client` as a recovery step**

`docker compose stop tunnel-client` makes a Docker Compose host of a Claude Enterprise MCP tunnel take no requests. Run it when you have recreated the containers and the proxy's log lacks `mcp-proxy listening`. With the tunnel client stopped, correct the error, then repeat the full command rather than a part of it:

```bash
docker compose stop tunnel-client &&
  docker compose up -d --force-recreate mcp-proxy tunnel-client &&
  sleep 5 && docker compose logs mcp-proxy
```

All of these commands run in the install's deployment directory.